**Where the $0.29-per-task figure comes from**

About $0.29 per task was the cost to beat for an insurance-claims agent built on the Claude API. Ten claims with human-labeled verdicts took 36 turns and $2.9063 altogether, each claim needing three to five turns, and every verdict matched its label (10/10). The configuration was deliberately unoptimized: Opus with effort set to high, the complete tool loop, and neither caching nor context management. This measurement is the baseline eval of the Claude Cookbook's cost optimization guide, dated August 9, 2026. It is one sample, and results vary between runs.